**Q: When I open a support case about a failed call, I can never line up Claude Code's telemetry with what the Claude apps gateway logged. Has that improved?**

It has, through two additions in Claude Code 2.1.295. The gateway's `inference` audit event now carries `upstream_request_id`, which is the request ID issued by Amazon Bedrock, the Anthropic API or whichever other upstream served the call. It exists for support cases. Separately, the gateway now puts a `request-id` header on its successful inference responses, and because of that the `request_id` recorded in Claude Code telemetry matches the gateway's audit log. Note that the header is described for successful responses. The first field links the gateway to the upstream provider; the header links Claude Code to the gateway.